A Claude user who connects their health records may want to know whether the connector can alter those records and whether the permission can be withdrawn later. For one connector, the Claude marketplace listing answers both questions: nothing is ever written to the record, and access can be revoked whenever the user chooses. Those commitments come from the listing for Flexpa, which retrieves records after the user authorizes it.